**Allow for all scheduled runs** is a choice you can select when Claude asks for approval during a scheduled task. If you select it for a Google Drive connector tool, later runs of the task can use that tool without asking. To reverse the choice, open the scheduled task, set it to **Manual**, and remove any approval listed under **Always allowed**.